Decisions and action items can end up buried deep in meetings, chats and documents, along with other work context. Finding that material is one of the uses stated on the Claude Marketplace listing for an AI enterprise search product that is powered by Claude and answers questions within Claude. The product credited there with surfacing it is Zoom Agentic Search.